Thinking blocks that arrive from the Claude API with an empty `thinking` field but an intact `signature` match the behavior of an extended thinking option launched on March 16, 2026. Dropping the thinking text was a way to stream faster, and keeping the signature maintained continuity across the turns of a conversation. It was not a way to pay less, because billing stayed the same. The option is the `display` field, set as `thinking.display: "omitted"`.